# Worked example: Presien's trenching test of Claude

When Presien, a maker of safety intelligence for construction and mining sites, evaluated models, two qualities mattered most. One was reasoning quality across complex, multi-source data. The other was reliability in multi-step agentic workflows that the team could trust and explain to enterprise customers.

A test on real worksite data shows what that meant in practice. Presien gave Claude one prompt containing four tasks:

1. Identify recent high-risk trenching detection events.
2. Create a toolbox talk for site crews.
3. Save a draft email to site leads.
4. Block the next morning in the calendar for a review before sending.

According to Anthropic's case study, which does not name the Claude model version, Claude executed the full sequence, reasoning across video, events, telemetry and policy documents.

Presien CEO Mark Richards compared the result with other models, which he said "struggled orchestrating complicated tool calls, or produced output that required significant human rework." By his account, Claude's adherence to instruction was precise, its content was genuinely usable, and it knew which tools on Presien's MCP server (its connection to Presien's data) to call without explicit instruction.

The same pattern appears in Presien's /loop platform as the end-to-end agentic workflow, which the case study calls the biggest leap in capability. A safety manager issues a single instruction for a complex, multi-step task and Claude carries out the whole sequence. Such a workflow can also be saved as a repeatable agent that runs continuously, recognizes a repeat scenario and deploys the workflow.